**Major's connections to existing systems**

Major, the Claude-powered platform for internal apps, workflows and AI agents, connects to the systems a company already has. Its Claude Marketplace listing names the company's CRM (customer relationship management system), chat, data warehouse and database, and adds "other tools" to that list. The listing also states how credentials for these connections are handled: they are kept server-side.